`docker compose ps cma-server` reports the state of a self-hosted Claude Managed Agents server on Docker Compose, and it is the check that follows every edit to the settings file, `compose.config.yaml`. Restart the service from the directory that holds the file, then confirm that the output shows `healthy`:

```bash
docker compose restart cma-server
docker compose ps cma-server
```

The check is needed because the restart command succeeds even when the server is unable to start.